Both `organization_id` and `workspace_id` can be written with `ant profile set`, and together with a new sign-in they let a profile in the Claude Platform `ant` CLI move to another organization or workspace. A profile is a named sign-in that keeps its organization and workspace for later sign-ins.

```bash
ant profile set workspace_id wrkspc_01... --profile other-ws
ant auth login --profile other-ws
```

For `workspace_id`, the second command cannot be skipped: credentials issued before the edit are not rebound until `ant auth login` runs under that profile again.